**Calendar app: separate day, start time and length. Are there formats for those?**

*I only know about `date-time`, and I want Claude to fill three distinct string fields.*

All three exist. Claude's structured outputs support four string formats for dates and times: `date-time`, `date`, `time` and `duration`. Use `date` for the day, `time` for the start and `duration` for the length of the event. Six more formats are supported: `email`, `hostname`, `uri`, `ipv4`, `ipv6` and `uuid`, which brings the total to ten. The list is the same for JSON outputs and for strict tool use (tools with `strict: true`). Some schema rules and limits differ on Claude 5.5 and earlier models.